Reports on budgets, time, financials, projects and people can be queried from a chat with Claude, and pages and comments can be written, changed or removed the same way, provided they belong to a Productive workspace. These are the reporting and docs functions of the Productive connector, found on the Claude marketplace.